Over lunch, two developers of a brewery's batch-scheduling assistant disagree. One remembers hearing that Claude's long-running agent product can operate with nothing retained. The other is sure that it never can. They want the right sentence for their architecture notes.

Each has part of the picture. Claude Managed Agents, which is in beta, is not eligible for zero data retention (ZDR). Exactly one case is carved out: self-hosted Managed Agents under Legacy ZDR. Both conditions belong to that exception, so self-hosting alone does not match it, and neither does Legacy ZDR alone. Sessions, the runs that reference an agent by ID, are stateful resources, and their transcripts persist until you delete them.

The sentence for their notes depends on two checks: whether the deployment is self-hosted, and whether it is under Legacy ZDR. Unless both answers are yes, they should write "not eligible for ZDR".